After an upgrade, Kenji's TypeScript backend starts throwing an error inside a shared helper. The helper was written for several kinds of Claude client, and it reads a property for user profiles on whichever client it receives. The failure appears only when the client is `AnthropicVertex`, the client class for Google Vertex.

This behavior was added on purpose. Version 0.22.0 of the Anthropic TypeScript Vertex SDK, released on 2026-10-20, made `AnthropicVertex` throw an `AnthropicError` when either of these properties is read:

```ts
// client is an AnthropicVertex instance
client.userProfiles;      // throws AnthropicError
client.beta.userProfiles; // throws AnthropicError
```

The reason is that `AnthropicVertex` doesn't serve the user profile endpoints. Merely reading the property triggers the error, and switching to the `beta` form does not avoid it. Kenji changes the helper so that it never touches either property on the Vertex client.